**I assumed Claude would draw the body and organs itself for an anatomy explorer. Is that how Claude Academy's example does it?**

The example prompt asks for the opposite. It tells Claude not to generate diagrams and to use existing illustrations from the npm package `@ebi-gene-expression-group/anatomogram`, specifically `homo_sapiens.male.svg` and `homo_sapiens.brain.svg`. Those files contain accurate drawings, and they already carry UBERON ontology IDs, the identifiers the app uses to target individual structures. The prompt also says how to include them: "Embed the SVGs directly into the HTML—no fetch requests needed." The package therefore provides the pictures, while Claude builds the app around them and writes the text for the information panels.